A build engineer wants pull requests blocked whenever someone breaks the company's Claude Code mod. He was about to write a script that searches the test log for the word "fail".

The exit status of `claude plugin test` makes that script unnecessary. The command exits with status 1 when a test fails, so it works in CI. Its output names each test and whether it passed, with timings that vary from run to run:

```text
tests/first-mod.test.ts:
(pass) /tally reports the tool calls the mod has seen [22.87ms]

 1 pass
 0 fail
Ran 1 test across 1 file. [0.19s]
```

Status 1 has a second cause. If your own mods can't load in the shell that runs the command, it prints a line starting `claude plugin test: hooks modules are turned off` along with the reason, and exits with status 1. When a CI job fails, he checks for that line.